A server that used to see two lines for one header may see only one after the client upgrades to the `anthropic` Python SDK 1.x. The cause is code that supplied, for example, `X-Label` and `x-label` as separate entries: 1.x regards them as one name and keeps whichever came later. To deliver both values, put them in a single entry separated by a comma:

```python
client.with_options(default_headers={"X-Label": "first,second"})
```

This follows from case-insensitive header merging.